**`forceLoginMethod` in Claude Code settings**

`forceLoginMethod` is a setting in a Claude Code settings file that requires a particular kind of login. With the value `"claudeai"`, an API key from an earlier Claude Console login doesn't count as an existing sign-in. With the value `"console"`, a claude.ai account doesn't count. When the existing sign-in is not the required kind, first-launch setup shows the login prompt, and the user must log in with the type of account that the setting names.